Creating Zoom marketplace apps, deleting an app and updating an app by manifest are three operations grouped under one non-admin permission. The API names are listed as "Create apps", "Deletes an app" and "Update an app by manifest". In the classic OAuth scope reference bundled with the Zoom plugin in anthropics/knowledge-work-plugins, these three form the whole list for `marketplace_app:write`, described as "Edit marketplace app".